**Q: First time setting up tau2-bench. Where does my Anthropic key go, and what do I do about the lines for all the other providers?**

The key goes in a `.env` file that you create from the template in the cloned repo:

```bash
cp .env.example .env
```

Open `.env`, find the `ANTHROPIC_API_KEY=` line, and replace `<your_key_here>` with your real key. For Anthropic's "Picking the Right Model" workshop, that is the only line to change. The workshop's τ-bench setup guide says the OpenAI, ElevenLabs, Deepgram and OpenRouter lines can stay as they are, because the workshop does not use them.